**Shutting out a few tools as URL sources for web_fetch**

Suppose a Claude Managed Agents agent has many custom tools, and URLs found in one tool's output should not be fetchable while the rest stay allowed. Name just the unwanted tool and use the filter with `"type": "except"` in the web_fetch config's `url_sources`. Up to 128 differently named tools can be listed, with one as the minimum. Zero entries is an error, because the way to exclude nobody is the value "all". This belongs to the beta Create Agent endpoint, which needs `managed-agents-2026-04-01` in the `anthropic-beta` header. Below, `read_inbox` must be a custom tool in the same `tools` array.

```json
"url_sources": {
  "client_tool_results": {
    "type": "except",
    "tools": [{"type": "tool_reference", "name": "read_inbox"}]
  }
}
```